`cast_to` is the argument that names the response type on the low-level client methods of the `anthropic` Python SDK, such as `client.get` and `client.post`. In 0.x, code wrote `cast_to=httpx.Response`. SDK 1.x runs on `httpx2`, the maintained fork of `httpx`, so the corresponding type is `httpx2.Response`. Its attributes are identical to those of the old class, which leaves code that reads from the result untouched.

```python
# 0.x
result = client.post(..., cast_to=httpx.Response)

# 1.x
result = client.post(..., cast_to=httpx2.Response)
```